**Repeating a membership removal**

Suppose a script removes a service account from a workspace through the Claude API and then sends the identical DELETE request again. The second request also gets HTTP 200, although the membership is already gone. This property, called idempotency, belongs to the Remove Workspace From Service Account endpoint of the beta organization API, whose path is `/v1/organizations/service_accounts/{service_account_id}/workspaces/{workspace_id}`. A request that names an archived workspace gets a 400 instead.